The corporate-legal plugin in Anthropic's Claude for Legal suite comes with Definely, iManage, TopCounsel and Solve Intelligence among its default connectors, and it shares each of them with at least one other plugin. Three of the four, Definely, iManage and TopCounsel, are also defaults in commercial-legal. The litigation-legal plugin shares TopCounsel, and ip-legal shares Solve Intelligence. The mapping is recorded in the current-connectors table of CONNECTORS.md in anthropics/claude-for-legal.